**Do background runs, delegation and advice exclude each other?**

They don't. One agent in Claude Managed Agents (beta) can write workflows that run many agents in the background, hand tasks to subagents directly, and consult an advisor model. Outside Amazon Bedrock, where neither `multiagent_20261001` nor advisor models are offered, the three are configured in a single `multiagent` value. Here it is as a Python dictionary for `client.beta.agents.create`, with placeholder agent IDs:

```python
multiagent = {
    "type": "multiagent_20261001",
    "workflows": {
        "type": "enabled",
        "predefined_agents": [{"type": "agent", "id": "agent_..."}],
    },
    "subagents": {
        "type": "enabled",
        "predefined_agents": [{"type": "agent", "id": "agent_..."}],
    },
    "advisor": {"type": "enabled", "model": "claude-opus-5-6"},
}
```